**Filter or group? Shaping a Get Artifact Activity query**

The Claude API endpoint `GET /v1/organizations/analytics/artifacts` returns a day's artifact creation by MIME type and sharing status. Two optional parameters reshape that result: `filter[]` narrows it, and `group_by[]` splits it.

**Use `filter[]` when you already know the slice you want.** Each entry is written `dimension:value`. Entries in the same dimension combine with OR, entries in different dimensions combine with AND, and a request takes at most 100.

**Use `group_by[]` when you want to compare.** It accepts `product`, `user_id` and `rbac_group_id`, alone or together, also with a cap of 100 entries.

*To separate Claude Code from Cowork:* group by `product`. Both report their artifacts as `text/html`, so `artifact_type` cannot tell them apart. The product values on this endpoint are the surfaces that create artifacts: `chat`, `claude_code`, `cowork` and `chat_cowork_unified` (Chat and Cowork unified). Filtering on `chat_cowork_unified` is accepted only where Chat and Cowork unified is available.

*To study one team:* send `filter[]=rbac_group_id:{id}`, where RBAC (role-based access control) groups identify sets of members. The id can be the tagged `rbac_group_...` form, which responses and the spend-limits API emit, or a bare group UUID. The filter matches anyone who held the group at any point in that UTC day, a rule called time-of-usage attribution.

*To compare all teams:* group by `rbac_group_id`. A user is attributed to every group held at any point during the requested UTC day, so the rows are not an exclusive partition and one person's artifacts can appear under several groups. For an organization-wide total, run the ungrouped query instead of adding group rows.